While drawing up notes for her team, a network engineer asks which piece of a new Claude-to-private-server setup handles encryption and routing, and which piece actually talks to the outside world.

In the container stack built by Anthropic's mcp-tunnels plugin, those jobs are split between two containers. The mcp-proxy container is Anthropic's proxy, and it does three things. It terminates inner TLS with a certificate that the user controls, it validates upstream IPs (the addresses of the MCP servers behind it), and it routes by hostname.

The cloudflared container is the tunnel agent. It connects outbound-only to the Anthropic tunnel edge, so no inbound ports are opened. It also shares the proxy's network namespace. For her notes, TLS termination, IP validation and routing go under mcp-proxy, and the outward connection goes under cloudflared.